A reviewer is looking at a pull request that rewrites how the Windows end-to-end tests are launched. The automated security check passed, and he asks whether that is enough to approve it. In the anthropics/claude-agent-sdk-python repository, a pass says nothing about those steps.

For the `test-e2e` job in `test.yml`, the workflow hardening check makes sure the matrix's only Linux entry is `ubuntu-24.04-firewall`, GitHub's runner that filters outbound traffic. It does not look at the macOS and Windows steps. Those steps run the tests through `.github/scripts/run-e2e-firewalled-macos.sh` and `.github/scripts/run-e2e-firewalled-windows.ps1`, as a separate non-administrator user whose outbound traffic the OS firewall limits to the Claude API.

The repository's CLAUDE.md file says to keep the two scripts by hand. The reviewer reads the change himself and confirms that the Windows tests still go through the firewalled script.